**Having Claude acknowledge or resolve PagerDuty incidents**

Suppose an incident team wants Claude to acknowledge a PagerDuty incident or mark it resolved from Claude Tag. Those actions become possible when the PagerDuty connector is given a read-write API key in place of the usual read-only one. That choice comes with a warning about reach: a private incident channel should be the only place where a connector holding such a key is switched on.